**Prompt v2 in the Claude Academy eval example**

Prompt v2 in the prompt evaluation example from Claude Academy's Claude with Amazon Bedrock course adds one instruction after the question placeholder. In Python:

```python
prompt = f"""
Please answer the user's question:

{question}

Answer the question with ample detail
"""
```

Prompt v1, the same template without the last line, averaged 7.66 on the grader's 1-10 scale. Prompt v2 averaged 8.7. The higher score suggests that the added instruction improved the prompt's performance across the example's test cases.